Before sending a screenplay to Claude for feedback, a script-coverage tool wants to show the writer how large the request is. The developer's workaround sends a throwaway request first, which wastes a model call just to measure the input.

Token counting is the feature for measuring input size, and on Amazon Bedrock's `bedrock-runtime` endpoint it has two conditions. It works only on select Claude models, so the developer should confirm that the model in use is one of them. It is also done through Amazon Bedrock's own `CountTokens` API, called with an AWS SDK such as `boto3` for Python. A project that sends its messages with Anthropic's SDK therefore needs an AWS SDK as well for the counting step.